**Q: My understanding is that the Zoom plugin's form assistant example tells the customer when an agent shows up and when they go away. Is that right?**

Yes. The Form Completion Assistant quick start, from the partner-built Zoom plugin in Anthropic's knowledge-work-plugins repository, handles two Zoom Cobrowse SDK session events for this: `agent_joined` and `agent_left`. Each handler shows the customer a banner and records the start or end of form assistance. The helpers `showBanner` and `trackEvent` are functions the app supplies.

```javascript
session.on("agent_joined", () => {
  showBanner("Support agent is now helping you");
  trackEvent("form_assistance_started");
});

session.on("agent_left", () => {
  showBanner("Support agent has left");
  trackEvent("form_assistance_ended");
});
```